**Q: I signed in to Claude Code with my Console account and no API key. It worked fine, and now requests fail with an expired profile login error. I thought the token renewed itself?**

It does renew itself, but only for as long as the sign-in lasts. A keyless Claude Console sign-in, available in Claude Code v2.1.242 or later, stores an OAuth token as an Anthropic profile. Claude Code refreshes that token automatically until the sign-in itself ends. From then on, requests fail with the expired profile login error until you sign in again.

To fix it, make sure `ANTHROPIC_API_KEY` is unset, run `/login`, and choose the Anthropic Console account. Then pick **Sign in with your Console account**, or **Create an API key** if your organization has turned off keyless sign-ins.